A service account's federated token is one example of the per-workspace credential that a workload needs on the Claude API. When a company splits its customers' traffic into a zero data retention (ZDR) workspace and a 30-day retention workspace, each workload gets a credential for every workspace it uses. Claude Platform on AWS and Claude Models on Google Cloud (Anthropic managed) work differently: there, the request itself names its workspace.